**Telling two deployment refusals apart**

A refused Claude API deployment that nobody edited has two possible explanations covered here. On certain older CLI releases, a response field is mistaken for a change, and upgrading to 2.18.0 or later is the fix. From 2.18.0 onward, `ant apply` rejects a deployment whose pause state was toggled after the last apply, even by the server following a failed run. Handle each such case separately: confirm no other changes were made to your resources, and pass `--force` on that run alone. The field behind the older `ant` behavior is `async_tools`.